**What file types does the Claude Console take for a tunnel's CA? Mine ends in `.crt` and I assumed it had to be `.pem`.**

A `.crt` file works as is. For MCP tunnels on Claude Platform (research preview), open the tunnel detail page, scroll to **Certificates**, and click **Add certificate**. The **Choose file** option accepts `.pem`, `.crt` and `.cer`, so you can upload `data/ca.crt` from the manual install directly. Pasting is the alternative. Print the certificate and copy the output in:

```bash
cat data/ca.crt
```

Once a certificate is registered, the **Needs certificate** badge next to the tunnel's name goes away. The file to register here is the CA certificate, not the server certificate `data/tls.crt`.